# Decision Guide: What `/feature-dev` Asks of You Before Coding Starts

The `/feature-dev` command in the Feature Development Plugin (anthropics/claude-plugins-official) instructs Claude to stop for your input several times before it implements anything. These are the checkpoints and what to have ready.

**If your request is vague (Phase 1, Discovery).** After creating a todo list of all phases, Claude is told to ask, when the feature is unclear, what problem you are solving, what the feature should do, and whether constraints or requirements apply. It then summarizes its understanding for you to confirm.

**If details remain open (Phase 3, Clarifying Questions).** The command marks this phase **CRITICAL** and says "DO NOT SKIP." Prepare to discuss edge cases, error handling, integration points, scope boundaries, design preferences, backward compatibility and performance needs. All questions should arrive in one clear, organized list, and architecture design waits for your answers.

**If you have no preference.** Replying "whatever you think is best" does not end the exchange. Claude is instructed to state its recommendation and obtain your explicit confirmation.

**If several designs look workable (Phase 4, Architecture Design).** Claude is to form an opinion on the best fit, considering small fix versus large feature, urgency, complexity and team context. You should receive a brief summary of each approach, a comparison of trade-offs, a reasoned recommendation and the concrete implementation differences. The choice of approach is yours.

**When you are ready to build (Phase 5, Implementation).** The rule reads "DO NOT START WITHOUT USER APPROVAL." Once you approve explicitly, Claude is told to read the relevant files from earlier phases, implement the chosen architecture, follow codebase conventions strictly, write clean, well-documented code and keep the todos updated.